**Practice problems: matching Claude vision workloads to platforms**

Vision means image input to Claude. An image source is the form in which the image is supplied: base64-encoded data in the request, a URL, or a Files API `file_id`.

**Problem 1.** A company uses the Messages API for a photo-captioning endpoint and Claude Managed Agents for a longer-running assistant. Both need images. Does Claude Platform on AWS cover the two?

*Answer.* Yes. Claude Platform on AWS offers vision through both APIs for all models. The same is true of the Claude API and of Claude Models on Google Cloud (Anthropic managed).

**Problem 2.** An image measures 6 MB after base64 encoding. Can it go into a Messages API request on Amazon Bedrock?

*Answer.* Not at that size. Amazon Bedrock caps each image at 5 MB, base64-encoded. Passing a URL is no way around the cap, because base64 is the only source accepted there. Resizing or cropping can shrink the image, and the lower total request size on Amazon Bedrock also applies. Changing models is unnecessary for vision itself, which all models on the platform support.

**Problem 3.** Would Amazon Bedrock (bedrock-runtime) take the 6 MB image from Problem 2?

*Answer.* No. Its Messages API supports vision on all models under matching terms: base64 sources alone, 5 MB per base64-encoded image, and a lower total request size.

**Problem 4.** The requests now succeed, and the developer wants better technique for reading sales charts. Where is guidance?

*Answer.* The multimodal recipe in the Claude cookbook, https://platform.claude.com/cookbook/multimodal-getting-started-with-vision, offers tips and best practices for tasks such as chart interpretation and pulling content out of forms.